**Turning off Microsoft 365 write tools on managed devices**

An administrator who wants Claude Desktop on 3P to stop offering write tools from Anthropic's remote Microsoft 365 connector starts by looking up the tool names and their scopes in the Microsoft 365 connector security guide. Each name then gets the value `"blocked"` inside the `m365` entry of `managedMcpServers`, under the `toolPolicy` key:

```json
"toolPolicy": {
  "outlook_create_event": "blocked",
  "sharepoint_upload_file": "blocked"
}
```

This control follows the device, not the person. Approved scopes in Microsoft Entra stay as they were, and the same user can write from an unblocked device. Pair it with an Entra control, such as revoking write scopes or granting them per user.